Noor, a caterer, heard from a friend that Claude had turned a pile of invoices into a tidy dashboard. Her own billing is under control. Her trouble is a sprawling list of what she spends on ingredients and rentals, and a second list of upcoming events in various stages of planning. She wonders whether Claude only does invoices.

Claude's spreadsheet creation covers other records too, including expenses and project tracking, and it picks features that make sense for the specific situation. Noor uploads her expense list as a spreadsheet or CSV file, describes her catering business and the numbers she cares about, and asks for an organized file. She can make a similar request for a project tracker for her events, naming any features she wants, such as filters or trend charts.